**Q: Last week I removed our Google Cloud identity from Claude Tag and connected it again so I could clear the credential-minting checkbox. I assume my path restrictions carried over?**

They didn't. In Claude Tag's federated agent access, removing a Google Cloud identity and connecting it again produces a new connection with no **Path prefixes** limits, and it stays that way until an admin sets them again. **Path prefixes** is the list of REST paths that Claude needs on the connection's hosts, and it is one of the three controls, with IAM and **Allowed hosts**, that keep Claude away from Google's Model Context Protocol (MCP) tools. Open the new connection's **Edit connection** dialog and enter the paths again, including the API version, as in `/bigquery/v2/` or `/storage/v1/`.